On her last day before leave, the administrator of a zoo's OAuth authorization server is writing a handoff note for the colleague who runs the keeper-rota agents. She also remembers that an admin API lets in anything from the internal network.

The colleague operates a self-hosted Claude Managed Agents deployment, which signs workload authorization grants (JWTs) and trades them for access tokens. The final step of trusting that deployment is this handoff. The note gives the operator:

- the exact issuer URL
- the token endpoint
- the scope names
- the client ID, if she registered a client

The admin API may belong in the note as well. The administrator must say whether a service on those ports, or on the ports of the MCP server (the tool server that agents call), trusts the deployment's network. An admin API is exactly such a service.